# Negative test plan for customer-billed Claude API requests

These cases check that a client for linked billing (beta, Claude API) reports malformed requests correctly. Linked billing lets an app charge a request to a customer's Claude organization, which is linked to one of the app's user profiles. Each case starts from a valid baseline and breaks one thing.

**Baseline:** The request authenticates as the app's operator service account, sets `bill_to: "user_profile"` in `billing_policy`, sends the `user-profiles-billing-2026-10-01` beta header, and names a linked customer in the `anthropic-user-profile-id` header.

| Case | Change | Expected result |
| --- | --- | --- |
| T1 | Remove `anthropic-user-profile-id` | 400 `user_profile_required` |
| T2 | Put a malformed ID in that header | `400 invalid_request_error`, no error code |
| T3 | Use an ID that isn't one of the organization's user profiles | `400 invalid_request_error`, no error code |
| T4 | Remove the beta header | `400 invalid_request_error`, no error code |
| T5 | Leave out a `billing_policy` field, or give one an invalid value | `400 invalid_request_error`, no error code |

T1 is the only case with a named code. An absent header and a bad ID are reported differently, although both are fixed by sending the customer's user profile ID. T4 is fixed by adding the beta header, and T5 by correcting `billing_policy`. Since T2 through T5 share a status and type, a test can't tell them apart on those two values.

Two controls guard against a client that is too strict:

- **C1:** A request made with the customer's access token doesn't need `anthropic-user-profile-id`, so the client shouldn't block it when the header is absent.
- **C2:** A request that sends no `billing_policy` doesn't need the beta header.

Behavior can change during the beta, so rerun the suite periodically.